**What does the Artifacts capability grant in a Claude Enterprise custom role?**

*What does ticking Artifacts in a custom role give people? I also can't find a capability for installed apps.*

On Enterprise plans, the Artifacts capability grants three things. Users can create artifacts from chat on the web and in Claude Desktop, create and publish artifacts from Claude Code and Cowork, and share chat and Cowork artifacts within the organization.

You can't find an apps capability because none exists. Installed artifact apps (beta) have no separate one, and users in custom roles without the Artifacts capability can't use them. The organization settings remain the main switch: if Artifacts or Install as app is off for the organization, no custom role can grant it.